An IT administrator named Gwen controls which MCP servers her company's developers get in Claude Code by distributing an exclusive `managed-mcp.json`. The QA engineers now report that starting Claude Code with its Chrome option is blocked, and they want it for checking web pages. Gwen would rather not give up the exclusive file to unblock them.

She can keep it. Claude Code 2.1.282, released September 24, 2026, added a managed setting named `allowClaudeInChromeWithManagedMcp`. It lets this command run alongside an exclusive `managed-mcp.json`:

```
claude --chrome
```

Because it is a managed setting, it goes in the managed settings that Gwen administers. The same release changed the error shown when Chrome is blocked so that it named `allowClaudeInChromeWithManagedMcp`, which gives the QA engineers the exact term to pass to her.